It is late in the shift, the person who signs off defect reports has gone home, and a process engineer wants to keep working on why a batch failed. She also wonders whether anything can go to the customer tonight. The claude-for-manufacturing plugin, published in the anthropics/claude-plugins-official repository, settles both questions in its contract for the nonconformance report (NCR). An NCR carries an `approval_state` of `draft`, `approved` or `rejected`. When that value is not `approved`, the `root-cause-capa` skill, which consumes the NCR, blocks for anything customer-facing, while the investigation may proceed as a draft. So the engineer can continue the analysis, and customer-facing output waits for approval. An approved record looks like this in the contract's made-up sample:

```yaml
approval_state: approved
approved_by: "Priya Raman, Quality Manager"
approved_at: 2026-09-07T16:05:00-04:00
```